An MCP server that only your network can reach cannot be used through the MCP connector directly, because the connector connects from Anthropic's side and needs an HTTP endpoint it can reach, directly or through an MCP tunnel. Claude Managed Agents (beta) offers a route without a tunnel. The agent emits `agent.custom_tool_use`, your self-hosted sandbox worker forwards the call, if it is allowed, to the server, and the response goes back as `user.custom_tool_result`. This approach is known as wrapping the MCP server as custom tools.